A bookkeeper named Sam serves two US clients. One keeps its books in Xero and the other in MYOB, and both need a quarterly estimate and year-end contractor forms. Sam wants to know what each system can contribute.

In the tax-season-organizer skill of Anthropic's small-business plugin, Xero supplies the profit and loss report (P&L) for the quarterly estimate, and bills and payments by contact for the payee list. For a US organisation, it also offers a 1099 report summary, which delivers the expected output of 1099 prep in one read. The queries are in `reference/connector-queries.md`.

MYOB provides the P&L only. It is read-only, holds three financial years of history, and has no contractor or vendor payee detail. It feeds the quarterly estimate and plays no part in 1099 prep.